**Q: How long can an application sit pending before the ip-legal portfolio audit calls attention to it?**

It depends on the asset type. The registration gaps check in `/ip-legal:portfolio --audit`, part of the ip-legal plugin in Anthropic's claude-for-legal repository, uses two thresholds. A trademark application filed more than 18 months ago that is still `pending` is flagged for a status check at the office, since it may need a response to an action. A patent filed more than 4 years ago that is still `pending` is flagged for a prosecution check. Both groups appear as lists under the REGISTRATION GAPS heading of the audit output.